`demo_compact`, a sample Python function from the Claude Cookbook (published March 20, 2026), compacts an agent's conversation and returns the result as a list with a single user message. It reads the summary from `resp.content[0].text`, where `resp` is the response of its `client.messages.create` summarizing call, and puts the label `[conversation summary]` on the line above it.

```python
summary = resp.content[0].text
return [{"role": "user", "content": f"[conversation summary]\n{summary}"}]
```

This list replaces the old messages, and the agent continues from it.